To decide how much effort new Claude conversations begin with on the organization default model, an Enterprise admin either selects a fixed level or follows Anthropic's recommendation, which adjusts on its own as recommendations change. The list of levels depends on the model, and certain models have no effort settings. This control is the default effort level dropdown under Default model; the automatic option reads "Use Anthropic's recommended default effort," and "Save changes" confirms the selection.